Developers who add persistent notes to a Claude API agent do not have to write the basic instructions for using them. The agent is already told to look at its memory before starting work and to assume that it could be interrupted. The instruction reads in part: "ALWAYS VIEW YOUR MEMORY DIRECTORY BEFORE DOING ANYTHING ELSE... Your context window might be reset at any moment". This check-memory-first, assume-interruption guidance arrives as a system prompt that the memory tool, type `memory_20250818`, injects automatically, and it covers the basic mechanics only.